Compare two agents built with the Go SDK for Claude Managed Agents. One is described as looking up current information online; the other is an open-ended helper with no stated web task. Only the first qualifies for web access, granted by setting `enabled` to true on `web_fetch` or `web_search`. The second follows Anthropic's Go examples, where both tools are off, and its user is told how to enable them.